**So this one has me stumped. My Managed Agents request on Amazon Bedrock returns a 400, and the only unusual thing in it is a config entry for `web_search`, which I switched off with `enabled: false`. Why would a disabled tool break anything?**

Naming the tool is enough to cause the failure. In the beta Claude Managed Agents API for Amazon Bedrock, a request fails with a 400 error if a `configs` entry of an `agent_toolset_20260401` tool names `web_fetch` or `web_search`, even with `enabled: false`. Amazon Bedrock does not support those two tools, and the agent toolset there holds only `bash`, `read`, `write`, `edit`, `glob` and `grep`. Remove the `web_search` entry from `configs` instead of disabling it, and do the same with any `web_fetch` entry.